**Worked Example: One Research Workflow, Three Divisions of Labor**

Delegation, as the Claude Academy course AI Fluency for Scientists (beta) defines it, is deciding well which parts of a piece of work stay with you and which parts the AI does. The decision is made for each piece of work, and it does not amount to handing over your whole job.

Consider a biologist whose workflow has six steps: frame the question, search the literature, plan the analysis, run the analysis, interpret the results, draft the write-up. Three of the course's five roles divide those steps as follows.

| Role | The biologist | The AI |
|---|---|---|
| You at the front | Frames the question | The five steps that follow |
| You in the middle | Interprets the results | The other five steps, including framing the question |
| You at the back | Reviews the work | All six steps |

On her first project, the biologist has her own view of what should be asked. She works at the front: she sets the question and decides what matters, and the AI handles the literature search, the planning, the analysis, the interpretation and the draft.

Her second project turns on reading the results correctly. She moves to the middle, where a scientist holds on to the single step that most needs their judgment and protects it. The AI does the framing, searching, planning, running and drafting.

For the third project she takes the back. The AI drafts everything from start to finish, and she releases nothing until it reaches the standard she has set.